**Does the agent's approval policy cover a session with different tools?**

No. When a session in Claude Managed Agents on Amazon Bedrock (beta) overrides the agent's tools, the agent's tools are replaced. A team that made each call wait for a reviewer on the agent has to repeat that work for this session. Inside the override, set the toolset's `default_config.permission_policy` to `{"type": "always_ask"}`, then give the same value to any per-tool `configs` entry carrying another policy.